The Enablement phase of a Claude rollout moves users from a first success to repeatable competence: every user gets at least one skill they rely on and at least one plugin (a package of skills and connectors) installed. Its centerpiece is the skills workshop, a hands-on session that champions, the internal power users, run once per department and where every attendee builds at least one skill for their actual work. Supporting it are 30-minute weekly office hours, a skill of the week posted in the team channel, and monthly cross-department champion demo days.